Chapter files at an audiobook producer are split and renamed by an agent, and the commands should run on the producer's own rendering machine. The developer works through Claude Platform on AWS and wants to know which sign-in options exist for the process on that machine.

A self-hosted sandbox in Claude Managed Agents (beta) covers this setup. Its environment worker claims sessions from a queue and runs each tool call locally. On Claude Platform on AWS, the worker has two ways to authenticate: AWS IAM (SigV4), or an API key generated in the AWS Console. An environment key from the Claude Console isn't a third option, since it doesn't work on this platform.

The IAM principal the worker runs as needs the `AnthropicSelfHostedEnvironmentAccess` managed policy, plus `sts:GetWebIdentityToken` and `sts:TagGetWebIdentityToken` granted in the developer's own policy.